# Design note: a session picker with branching, on the Python Agent SDK

This note describes a tool built on the Claude Agent SDK for Python that lists past agent sessions (saved conversation histories), previews them, and lets a user either continue one or branch from it.

**Listing and preview.** `list_sessions()` enumerates the sessions on disk and fills the picker. `get_session_messages()` reads a session's messages for the transcript view. The pair also suits cleanup logic. A TypeScript port would call `listSessions()` and `getSessionMessages()`.

**Labels.** IDs such as `5b3f2c1a-8d4e-4f6b-9a7c-2e1d0f9b8a6c` are hard to scan. `rename_session()` gives a session a human-readable title, `tag_session()` organizes sessions by tag, and `get_session_info()` looks up a single session. The TypeScript names are `renameSession()`, `tagSession()` and `getSessionInfo()`.

**The branch action.** Branching is a fork: a new session that opens with a copy of the selected session's history and goes its own way from there. In Python, the call pairs `resume` with `fork_session=True`, and the new ID comes from the `ResultMessage`:

```python
from claude_agent_sdk import query, ClaudeAgentOptions, ResultMessage


async def branch(session_id, prompt):
    forked_id = None
    try:
        async for message in query(
            prompt=prompt,
            options=ClaudeAgentOptions(
                resume=session_id,
                fork_session=True,
                max_turns=5,
            ),
        ):
            if isinstance(message, ResultMessage):
                forked_id = message.session_id
    except Exception as error:
        print(f"Session ended with an error: {error}")
    return forked_id
```

**Effect on the picker.** A fork never replaces its parent. The selected session keeps the same ID and the same history, and the fork has a distinct ID, so the picker treats them as two independent entries that can each be resumed. The interface should also tell users that a branch covers conversation only, because files edited by a forked agent change for every session in that directory.